`claude_project_id` is a string field returned by the Delete project endpoint of Anthropic's Compliance API, `DELETE /v1/compliance/apps/projects/{project_id}`. It holds the ID of the Claude project that was deleted. In the example response below, the values of the two ID fields are placeholders, and `id` is a deprecated field with the same value as `claude_project_id`:

```json
{
  "id": "id",
  "claude_project_id": "claude_project_id",
  "type": "claude_project_deleted"
}
```